**`agent:` accepts three forms in a Ruby session call**

`agent:` is the parameter of `client.beta.sessions.create` that selects the agent for a Claude Managed Agents session in the Ruby SDK. Its first form is a plain ID. Its second is a typed hash that names the version as well. Its third, `agent_with_overrides`, overrides the agent's `model`, `system_` or `tools` for that session only. The first two are written like this:

```ruby
client.beta.sessions.create(agent: agent.id, environment_id: environment.id)

client.beta.sessions.create(
  agent: {type: "agent", id: agent.id, version: agent.version},
  environment_id: environment.id
)
```